**`WebSearch` tool input in a Claude Code PreToolUse hook**

`WebSearch` is the Claude Code tool that searches the web. A PreToolUse hook, which runs before a tool call, reads the search text from the string `query` in `tool_input`. Two optional arrays filter by domain: `allowed_domains` includes only results from the listed domains, and `blocked_domains` excludes results from the listed domains.

```json
{
  "hook_event_name": "PreToolUse",
  "tool_name": "WebSearch",
  "tool_input": {
    "query": "react hooks best practices",
    "allowed_domains": ["docs.example.com"]
  },
  ...
}
```